**Reviewing a coworker's PR. They left `issuer` on our public hostname in the auth server's discovery document while tunneling OAuth through a Claude Platform MCP tunnel. Approve?**

Ask for a change. In the split-endpoint setup, `authorization_endpoint` is the only URL that points at your allowlisted host, and everything else, `issuer` included, points at the tunnel. The `/.well-known/oauth-authorization-server` response should read:

```json
{
  "issuer": "https://auth.<tunnel-domain>",
  "authorization_endpoint": "https://<your-allowlisted-host>/authorize",
  "token_endpoint": "https://auth.<tunnel-domain>/token",
  "registration_endpoint": "https://auth.<tunnel-domain>/register",
  "code_challenge_methods_supported": ["S256"]
}
```

While you're in the diff, confirm that the token and registration endpoints use the tunnel host and that `code_challenge_methods_supported` lists `S256`. MCP tunnels on Claude Platform are a research preview feature.